**Test plan for a Python helper that adds IP allowlist ranges**

The helper below wraps the beta IP allowlist methods of the Claude Admin API in the Python SDK. It reads the organization's list and writes it back with one more range, keeping every existing entry because omitted ranges are removed.

```python
import anthropic

def add_range(new_range):
    client = anthropic.Anthropic()
    allowlist = client.beta.organization.ip_allowlist.retrieve()
    return client.beta.organization.ip_allowlist.update(
        ip_ranges=[*allowlist.ip_ranges, new_range],
        ip_ranges_version=allowlist.ip_ranges_version,
    )
```

**Case 1: order of operations.** The read (`GET /v1/organizations/ip_allowlist`) comes first, and the write (`POST /v1/organizations/ip_allowlist`) carries the complete list and the version from that read. The third step, waiting for the change to apply while watching applications for 403 responses, belongs to whoever calls the helper.

**Case 2: response shape.** Fixtures for the read and the write share four fields: `"type": "ip_allowlist"`, `ip_ranges`, `ip_ranges_version` and `enforcement`. Include one fixture with `{ "type": "enabled", "admin_access": { "type": "any_address" } }` and one with `{ "type": "disabled" }`, which has no `admin_access`.

**Case 3: ordering.** Start from `198.51.100.0/24` and `203.0.113.0/24`, then add `2001:db8::/48`. The response sorts ranges as text, so the new range is in the middle. An assertion that expects it last will fail, so compare the ranges as sets.

**Case 4: version.** The write's response carries a new `ip_ranges_version` for the changed list.

**Case 5: failure.** A write saves everything or nothing, so no fixture should model a partly saved list. Test inputs use the allowlist's entry format.

**Out of scope.** Swapping out a range that is still in use follows a separate procedure for moving traffic to a new range, and this helper doesn't implement it.